Which risk tier an AI system lands in turns on three things: its function, the parties it affects, and how consequential its decisions are. Getting there requires each applicable regime's own tiers (prohibited / high-risk / limited / minimal is one example, and a regime may have its own equivalent) and the criteria for each, backed by pinpoint citations to primary sources. Even a possible brush with a prohibited practice counts as critical and must be raised at once. Claude is assigned this research by the `aia-generation` skill for AI impact assessments in Anthropic's claude-for-legal repository.